**Q: Before I brief our next round of concepts, I'd love to see what rival brands are running. Can Adspirer Social Ads help with that, and where does it get the ads?**

Yes, competitor ads research is built into Adspirer Social Ads, the paid social agent listed in the Claude marketplace. It pulls any brand's live Meta and TikTok ads from the public ad libraries. With those ads in view, you can see which creative and which angles the brand is currently running, then brief new concepts against them. The agent's tool list includes one named `competitor_ads_research`.